**Could one generic resource class cover both skills and skill versions in my Claude Platform client, or do they behave too differently?**

As far as methods and paths go, one class fits both. The Skills API applies the same four verbs (create, list, get, delete) at each level:

| Path kind | Skills | Versions | Methods |
|---|---|---|---|
| Collection | `/v1/skills` | `/v1/skills/{id}/versions` | `POST` (create), `GET` (list) |
| Single item | `/v1/skills/{id}` | `/v1/skills/{id}/versions/{version}` | `GET` (get), `DELETE` (delete) |

Give the class a collection path. Create and list call that path directly, while get and delete append the item's identifier. The version instance needs a skill ID when you build it, since `{id}` is part of its collection path.